A postdoc in a microbiology lab has been using Claude for odd jobs, such as rewording an abstract, but she suspects she is missing better ways to fit it into her research. She wants something organized, with a known time cost, that she can finish over a few evenings. Claude Academy offers a course for this called AI Fluency for Scientists, currently in beta. It is a structured program that teaches scientists how to approach their work in an AI-fluent way. The course has 40 lessons and takes about 3 hours in total. It does not award a completion badge, so she should take it for the skills it teaches and not expect a credential to add to her CV at the end.